Some participants are randomized but never receive a dose, for instance because they withdraw consent first. A protocol may leave them out of an efficacy analysis and count only randomized participants with one or more doses of study intervention. If that narrower group serves as the primary efficacy population, Anthropic's clinical-trial-protocol skill (anthropics/healthcare) asks for a stated rationale, such as the never-dosed having no opportunity to benefit; it can also serve as a supportive analysis. The skill calls this group the modified Intent-to-Treat (mITT) population and defines it only if applicable.